**Briefing: "The expanding toolkit" at Code w/ Claude 2026**

"The expanding toolkit" was one of the sessions at Code w/ Claude 2026, Anthropic's Code with Claude event. Its page on claude.com, at https://claude.com/code-with-claude/session/sf-the-expanding-toolkit, offers a recording.

*The premise.* The session description opens with a claim about the preceding year: "capabilities that used to require heavy scaffolding have moved into the model." Scaffolding here means the supporting code and structure built around a model to get a behavior that the model does not supply by itself. Four capabilities are named as examples of the shift:

- reliable tool use
- context management
- writing and running code
- computer use

The list closes with "and more," so these four are not presented as the complete set.

*The plan.* Three things were promised for the session. It would first walk through the capabilities that had moved into the model. It would also show what changed between model generations, although the description does not identify those generations by name. Finally, it would demonstrate how the capabilities compose, meaning how they combine, into "agents that finish work instead of just starting it."

*How the parts connect.* The premise concerns where a capability lives, either in external scaffolding or in the model. The demonstration concerns what the capabilities produce when they are used together, which the description says is an agent that completes its work.